`F<n>.patch`, in the Claude Security plugin for Claude Code, is the raw diff that git wrote (`F<n>.diff`) with a header of `#` comments placed above the first `diff --git` line. `git apply` ignores that header. It names the finding and gives the trust label, the three claims (`targeted`, `no_new_vulnerability`, `behaviour_unchanged`) with their evidence, and the one-line apply command. When `untested` is true, meaning no test in the project's own suite exercises the patched code, the header also carries a coverage notice.